Setting the instructions on a Claude Tag Bundle from Python, and reading them back from the Bundle object, became possible on 2026-11-16 in Anthropic's Python SDK. Release 2.9.0 began including instructions when a Bundle is returned, and it introduced the operation that writes them, which is called Update Bundle.